**Beginner here. For custom tools in Claude Managed Agents, who does what on `allow` versus `deny`? I can't tell which side produces the result.**

The two values of `evaluated_permission`, the permission outcome on each custom tool call, send you in opposite directions.

With `allow`, the work is yours. Your application runs the tool, since custom tools execute in your code, and then sends the result back. The exception is a call that closed before you ran it, for example after an interrupt, which you skip.

With `deny`, your application leaves the tool unexecuted. The agent still learns what happened, because it receives a tool result saying the call was denied.

A third value, `ask`, means you approve or deny the call first and run it only if you approved. All of this is part of permission policies, which are in beta.